Rafael manages field technicians for a solar installer on a Claude Team plan. One technician asks what gets collected when she speaks to Claude on her phone instead of typing. Another asks whether Claude knows where he is. The company's developer adds a third question about letting Claude operate a computer.

Each question concerns one feature, and the Anthropic Privacy Center at privacy.claude.com has an article for each in its Commercial Customers collection, which covers the API, the Console, and the Team and Enterprise plans. For speaking into the phone, Rafael can share "What Personal Data is collected when using dictation on the Claude Mobile Apps?" For whereabouts, the article is "Does Claude use my team members’ location?" For the developer, "What personal data will be processed by Computer use?" covers the feature named Computer use.